**Why a new Admin API key reaches only one organization**

A freshly created Admin API key that covers a single organization likely came from claude.ai or the Claude Console, since new keys from those places have that scope. Older keys were not narrowed and retain the access they had. For a key spanning every organization under a parent, create it at admin.claude.com, once the parent is enrolled and has a Claude Enterprise organization among its members. The enrollment is in Centralized Management, out of beta as of December 8, 2026.